**Components, canvas edits and a handoff to code: which announcement?**

Three abilities came together in one Anthropic release note: staying with a user's components from one project to the next, editing on the canvas, and handing work off to Claude Code. The product is Claude Design, and the update was a beta. Anthropic announced it on June 17, 2026 in the changelog on claude.com, under the headline "Claude Design now follows your design system."